An agent tuning the latency of a Claude API application with the claude-api skill may need two answers at once: how much it may spend, and which measured result to apply. It writes what it found first, then gathers both decisions in a single tool call that offers concrete options for each, not a paragraph of prose. That tool is `AskUserQuestion`. Headless runs may lack it; the fallback there is one short question at a time, or a stated assumption if the user said not to wait.